Three elements, not four, make up a Delaware breach of contract claim: contractual obligation, breach and damages, with causation treated as part of breach. The authority cited is *VLIW Tech., LLC v. Hewlett-Packard Co.*, 840 A.2d 606 (Del. 2003). A claim seeking specific performance picks up what is labeled a "5th element", the absence of an adequate remedy at law. The 4-element baseline (contract, performance, breach, damages) follows CACI 303, a pattern instruction. This comparison is the one given by the civil mode of the `claim-chart` skill, part of the litigation-legal plugin in Anthropic's claude-for-legal repository.